The page titled "What's New in Claude Fable 5.2" names one model, but its content applies to a second as well: Claude Mythos 5.2. For both Claude Fable 5.2 and Claude Mythos 5.2, it describes capabilities, API changes and availability on Claude Platform. The URL is `https://platform.claude.com/docs/en/models/fable-5-2/whats-new-fable-5-2.md`, under the `fable-5-2` path of the models documentation.